# Checking only the first tag on a formula sheet

A cosmetics brand blocks spreadsheets tagged as unreleased formulas from being uploaded to Claude. Its Python service looks at the first tag in the list. Files with several tags sometimes pass, and untagged files raise an `IndexError`.

In Inference hooks (Claude Enterprise organizations only), a beta file check sends the AI security server a file frame. When `sensitivity_labels.type` is `found`, `labels` lists 0 to 16 Microsoft Purview sensitivity labels in no set order. An empty list means Anthropic found none. The check must cover the whole list:

```python
result = frame["file"]["sensitivity_labels"]  # frame: parsed request body
blocked = result["type"] == "found" and any(
    label.get("label_id") in BLOCKED_IDS for label in result["labels"]
)
```

`BLOCKED_IDS` is the brand's own set of label GUIDs. A label is only text in the file, so anyone who can edit the file can change or remove one.